**Q: Someone told me to run the "Historical Balance Format" report in TRES Finance. I've looked all over the interface and can't find it. Where is it hiding?**

You won't find it listed on its own, because Historical Balance Format (API type `HISTORICAL_BALANCE`) is not a standalone UI report. According to the TRES Finance report catalog, it is generated when the Asset Balances report is exported with Time Capsule enabled. So export Asset Balances with Time Capsule on for the past date you need. The result has the same columns as Asset Balances, but the balances shown are reconstructed at the selected past date instead of being current.